To get from the top bar to the canvas or the properties panel in Claude Design without a mouse, press F6 to go forward or Shift+F6 to go back. The toolbar floating over a selection becomes an extra stop while the properties panel is closed. As an alternative, Mac users can press Cmd+F6 and Cmd+Shift+F6, and Windows users Ctrl+F6 and Ctrl+Shift+F6. One caution applies during a text edit: leaving with F6 does not end the edit, so close it with Escape or Tab before switching areas.